Data retention for the Claude Code Analytics API has no specified deletion period. Historical Claude Code analytics data is retained, and it remains accessible through the API. To read an earlier day, a client passes that UTC date in `starting_at`, for example `starting_at=2025-09-08`. Each request returns metrics for that single day only.